A developer is setting up a shared folder to collect the artwork her team requests from Claude, and she needs to know which kinds of files will land in it and in what order.

If the work is done under the canvas-design skill from Anthropic's anthropics/skills repository, its instructions settle both questions. They lay out two steps:

```
1. Design Philosophy Creation (.md file)
2. Express by creating it on a canvas (.pdf file or .png file)
```

The design philosophy is a written aesthetic movement, and it comes first because the artwork is its visual expression. The skill also restricts formats with the line "Output only .md files, .pdf files, and .png files." Her folder should therefore be planned for a Markdown document describing the philosophy, followed by a PDF or PNG holding the art.